Which API version does a request from a C# application use? Each call to the Claude API has one, and for calls made through the official C# client the answer depends on a release date. The API version in effect is whichever was current at the time the client's major version came out. To work it out for a project, look at the major version of the installed `Anthropic` NuGet package, the Anthropic C# SDK.